**Code review: continuing a long-running custom Skill**

The change below handles Agent Skills in the Claude Messages API with the Anthropic Python SDK. Skills execute in a container through the code execution tool. Before this loop, `client.messages.create` was called once with `messages` and the same custom Skill, producing `response`.

```python
max_retries = 10

for _ in range(max_retries):
    if response.stop_reason != "pause_turn":
        break

    messages.append({"role": "assistant", "content": response.content})
    response = client.messages.create(
        model="claude-opus-5-6",
        max_tokens=4096,
        container={
            "id": response.container.id,
            "skills": [
                {
                    "type": "custom",
                    "skill_id": "skill_01AbCdEfGhIjKlMnOpQrStUv",
                    "version": "latest",
                }
            ],
        },
        messages=messages,
        tools=[{"type": "code_execution_20250825", "name": "code_execution"}],
    )
```

**The exit test: approved.** A Skill operation may span several requests, and `pause_turn` is the stop reason returned when the API pauses one. Any other value ends the loop, and `max_retries` caps it at 10 continuations.

**The appended message: approved.** A paused response goes back as-is, so `response.content` is used whole. An ordinary multi-turn exchange differs here. There the assistant message can hold only the earlier text, built with `"\n".join(block.text for block in response1.content if block.type == "text")` where `response1` is the prior reply, because the container ID carries the execution state. That text-only form does not suit a paused turn, which needs the unaltered response.

**The `container` object: approved, keep it intact.** `id` and `skills` belong together. Dropping `id` would start a new container and lose the files produced earlier in this turn. The same shape is what reuses a container between normal conversation turns.

**The `tools` list: approved.** Skills require code execution, so the tool is repeated on each call.